**We're torn between writing our own review workflow with the Claude Code GitHub Action and just using Code Review. Is the hand-written one some different reviewer from what quick setup gives you?**

It is the same plugin. A workflow that installs the `code-review` plugin and runs its skill uses exactly the plugin behind the review workflow that quick setup (`/install-github-app`) creates. The reason to write and maintain the file yourself is control: you decide the prompt, the model, and the triggers.

If nobody on your team wants to own a workflow file, pick Code Review instead. That is a separate product that reviews pull requests automatically, without a workflow to write or maintain.